**An entry tied to a single node**

A SPIRE registration entry for a pod that calls the Claude API may name a parent ending in a node UID, such as `spiffe://prod.example.com/spire/agent/k8s_psat/prod-cluster/NODE_UID`, where the UID was obtained with `kubectl get node <node-name> -o jsonpath='{.metadata.uid}'`. That URI is the agent ID SPIRE auto-generated for that one node. If the entry is meant to match workloads wherever in the cluster they run, it needs a different parent: set `-parentID` to a node alias.